Wholesale orders at a coffee roastery arrive as chatty emails, and the developer wants Claude Opus 5 to call the order-entry function instead of replying in prose. A system prompt nudge came first. Now the developer plans to require the call through `tool_choice` and asks whether that changes the overhead.

It does, by a fixed amount. When a request includes tools, the Claude API adds a system prompt that enables tool use, and its size depends on both the model and `tool_choice`. The values `auto` (the default, where Claude decides each turn) and `none` share one count. The values `any` and `tool` share a second count, which is larger on every model that lists both.

On Claude Opus 5 the figures are 286 tokens for `auto` or `none` and 406 for `any` or `tool`, so the switch adds 120 tokens per request.